**Before and after launch: which Linked billing rules change**

Several rules of Linked billing (in beta on the Claude API) depend on whether an app is live. "Linking" here means connecting an organization to the app so that the app can bill requests to it.

| Question | App isn't live | App is live |
| --- | --- | --- |
| Who can link? | Only people on the app's **Test users** list | Any eligible customer |
| Is **Who can link** fixed? | Yes, at **Test users only** | The lock applies only until the app is live |
| How many people can try it? | Up to 10, the size limit of the list, which is separate for each app | Linking isn't confined to the list |

While the app isn't live, everyone who links must also set a monthly spend cap no higher than $50 USD.

The OAuth apps page in the Claude Console shows where the app stands. **Testing** means it is unpublished, and **Active** means it is live. **In review** means that Anthropic is reviewing the app or a change to it, and **Not approved** means that Anthropic finished such a review without approving.

One rule can turn on publishing rather than on going live. A test user links an organization in which they have the Admin or Billing role, and until the app is live that may be the organization that owns the app. However, if Anthropic has limited the owning organization to billing customers, this self-link works only in the **Testing** status. Once the app is published, requests billed through it get `linked_billing_required`.